**Walkthrough: one issuer URL from setup to first use**

Dana administers Claude for a company on the Enterprise plan and wants Datadog ready for everyone. She uses Enterprise-managed auth (Team and Enterprise plans) with Claude-issued auth, the beta identity source, which is set up once per connector.

In Organization settings > Connectors she selects Datadog, opens the Configuration tab, and clicks "Set up" next to Managed authorization. On the Connect step she picks "Claude-issued" under Identity source and copies the issuer URL.

That URL is unique to her organization. Claude sends the connector a signed assertion under it, and the service relies on it to confirm that Claude signed the sign-in for a current member. The service must therefore list it as a trusted issuer. Dana isn't a Datadog admin, so she passes the URL and the provider's setup guide, linked from the Connect step, to a colleague who adds it for their workspace in the admin console. If a service hands back a workspace or tenant ID, it goes in Claude's tenant field.

Back in Claude she clicks "Test connection", then "Enable and continue," and keeps the default, under which all roles get the connector.

Before any announcement she asks three users to confirm that Datadog is connected and to run a real request. Two find it already connected, with no sign-in page or consent screen. The third sees the usual Connect prompt, because his Claude email doesn't match an account in the service and so he wasn't connected automatically.